No new Kubernetes Secret is needed to replace a leaked connect token when a secrets tool writes it for a Claude Enterprise MCP tunnel on Helm. The existing Secret stays. The tool writes the replacement token into it, and you confirm that the replacement is there. The leaked token must never be written back. What remains is a pod restart, which you trigger by applying a change that sets any new value for `tunnel.tokenVersion`.